# Comparing tool sets: forks, subagents and teammates in Claude Code

The kind of agent that Claude Code starts decides which tools it gets. A subagent's starting point is the built-in and MCP tools of the main conversation. One filter drops a short list of tools from all subagents, and a second trims the built-in tools of subagents in the background, which is the default mode.

| Kind of agent | How its tools are determined |
| :- | :- |
| Fork | Bypasses both filters and has exactly the tool pool of its parent conversation |
| Foreground subagent | First filter only |
| Background subagent | Both filters |
| Teammate in an agent team | Additionally keeps the task tools and the cron tools |

The task tools that teammates keep are `TaskCreate`, `TaskGet`, `TaskList` and `TaskUpdate`. The cron tools are `CronCreate`, `CronDelete` and `CronList`.

Two tools show how these differences play out.

`ListAgents` is filtered like any other built-in tool. In a session with cross-session messaging enabled, a foreground subagent inherits it. Run the same subagent in the background and the tool is gone.

`WebFetch` depends on how the session reads web pages. When Claude reads them through the built-in `web-fetch` subagent, the main conversation holds no `WebFetch` of its own. Forks and teammates have none in that session either. Other subagents started with the Agent tool are still able to call `WebFetch` directly.